**`POST /v1/organizations/plugins/{plugin_id}` in the Plugins API**

`POST /v1/organizations/plugins/{plugin_id}` changes the served version of an organization-owned plugin, meaning the version that members of a Claude Enterprise organization are served. Passing an earlier version rolls the plugin back, and passing a newer one promotes a build that was stored without being served. The endpoint creates no new version. Members get the change before the response returns, and the response body is the plugin. It belongs to the Claude Enterprise Plugins API and needs an Enterprise Admin API key with the `write:plugins` scope.